`defaultEnabled` is a Boolean in a Claude Code plugin's `plugin.json` that decides whether the plugin starts enabled when the user hasn't set it in `enabledPlugins`. The default is `true`. A marketplace entry can carry the same field, and its value overrides the manifest's. After a user's `enabledPlugins` entry has been written, it survives plugin updates, so a release that changes `defaultEnabled` leaves that existing user's setting as it was.

```json
{
  "name": "deploy-tools",
  "defaultEnabled": false
}
```